**Making someone an Owner when group mappings assign the User role**

When group mappings in Claude for Government make a member a User, an ordinary Owner can't select **Owner** for them on the **Users** page if the mappings would reverse it. Release 2026.11.13.1 set that restriction and gave Primary Owners and tenant administrators a way to grant the role anyway. The Compliance API records such a grant as a `user.role_changed` activity that includes this field:

```
owner_pinned: true
```